To handle a Zoom Team Chat webhook, a server needs to know what kind of event occurred and what data came with it. The JSON request body answers both. Event-specific values like `accountId`, `toJid` and `cmd` sit inside an object named `payload`, and the type, such as `bot_notification`, sits in a field named `event`. The handler in the Team Chat webhook guide of the Zoom plugin for Claude pulls both out in one line:

```javascript
const { event, payload } = req.body;
```